The Docker network condition is one of four requirements for changing a Claude Enterprise MCP tunnel on Docker Compose with no gap. It says that your MCP servers must not use the network of the first Compose project, the one serving now. The reason lies in how the procedure works: it starts a second Compose project from the same directory, and that project gets a separate Docker network. An install whose MCP servers do use the first project's network cannot take this route and has to deploy the change the standard way, during which the host briefly takes no new requests.